**`managedMcpServers` in Chat (Claude Desktop on 3P)**

`managedMcpServers` provisions MCP servers in Claude Desktop on third-party (3P), and those servers are available in Chat with the same tool permissions and approvals as tasks. Three cases can go without an approval prompt. A plugin's mod can skip the prompt when it calls a tool that has no policy. The built-in web search runs unprompted. In Claude Desktop 20.3155.0 or later, some read-only tools also run with no prompt.